**My continue request on a thread came back with an `error_code` starting with `thread_`. I still have the resumption token. How would I resume from my own saved history?**

Start with the message threads error table for that code. The Claude API's Resumable Messages beta (header `resumption-2026-10-08`) adds rules on top. To resume with the full conversation, either in a new thread or with no `thread` at all, include:

- `system` and `tools`
- the earlier turns
- the complete blocks of the paused turn
- the same token
- the same beta headers

This differs from a continue request, which omits `system` and `tools` and sends empty `messages`. Opening a new thread doesn't loosen anything: the limit on which fields can change when resuming applies there too.